ENISA, the EU's cybersecurity agency, is listed in the Regulatory Source Catalog for its cybersecurity and NIS2 guidance, but without a feed URL. The catalog, used by the reg-feed-watcher skill in Anthropic's claude-for-legal regulatory-legal plugin and verified as of May 2026, warns that ENISA discontinued its RSS feeds with its new website. Email alerts are the only channel until a new subscription mechanism launches.